While exporting last quarter's Zoom Contact Center statistics, a data analyst notices that her file contains the same first batch of records over and over, and the script never finishes. The loop comes from `next_page_token`, the value used to request the next page from historical analytics endpoints. The Zoom plugin, a partner-built Claude plugin, lists this repeating-first-page problem in its Contact Center reference and recommends three fixes. All filter parameters should stay stable while paging. The token should be sent exactly as returned, with no changes to sort or filter inputs mid-stream. Client code should include duplicate-page detection and stop conditions. She fixes the filter values once at the start of the export, passes each token through untouched, and makes the script halt when a page matches one it has already seen.